# Four gates to pass before you expect tool spans from a self-hosted sandbox

In a Managed Agents self-hosted sandbox, your sandbox runs the agent's tools, and an Anthropic SDK component called the environment worker does the running. OpenTelemetry spans for those tools come from the SDK. Check these gates in order, since a later one doesn't matter until the earlier ones are passed.

**Gate 1: the platform lists SDK tracing for Managed Agents.** The Claude API does. If you are tied to AWS, look to Claude Platform on AWS, because Amazon Bedrock and Amazon Bedrock (bedrock-runtime) have no Managed Agents entry. If you are tied to Google Cloud, look to Claude Models on Google Cloud (Anthropic managed), because Claude Models on Google Cloud (Google managed) has none.

**Gate 2: the worker uses one of three SDKs.** The environment worker traces the tools it runs in the Python, TypeScript, and Go SDKs.

**Gate 3: tracing is set up in the right process.** Configure SDK tracing in the process that runs the worker, and register the tracer provider before the first call. Confirm that `ANTHROPIC_OPEN_TELEMETRY` isn't `false`.

**Gate 4: spans can leave the sandbox.** Allow network traffic from the sandbox to your observability platform or OpenTelemetry Collector.

**What you see after the fourth gate.** Each work item gets one `anthropic.environment.work` span, which groups a span for every tool the worker ran and every request it sent.

**What the gates don't provide.** SDK tracing follows your side: the requests your code sends and the tools your worker runs. The session itself and the agent's work in it, such as model requests, are covered by API tracing, which has its own setup. When the worker sends a tool result, that request's API span nests under its SDK span.